**Revealing or rotating a tunnel's token in the Claude API**

Rotating a tunnel's token in the Claude API takes a POST request that carries the required beta header:

```http
POST /v1/tunnels/{tunnel_id}/rotate_token
anthropic-beta: mcp-tunnels-2026-06-22
```

Revealing the token also uses POST and the same header, but the path is `/v1/tunnels/{tunnel_id}/reveal_token`. The two calls are named Rotate Tunnel Token and Reveal Tunnel Token, and they are part of the research-preview Tunnels API, which can change with no deprecation period.